A résumé-screening tool sends a long hiring rubric and then one candidate's résumé to the Claude Messages API. The developer marked the résumé block for reuse, assuming the system would notice that the rubric before it never changes. Every response shows tokens written and none read.

In Claude's prompt caching, a write happens only at the breakpoint, the block carrying `cache_control`. Here that block holds a new résumé each time, so the hash of the prefix never matches a previous one. The lookback, which searches earlier positions in the prompt for a hit, cannot rescue this. It finds only entries that earlier requests wrote at their own breakpoints, and no request wrote one at the end of the rubric.

Moving `cache_control` to the rubric's last block fixes it. Later matching requests within the cache lifetime can then report `cache_read_input_tokens` above zero.